An on-call engineer asked Claude to check an alerts channel in Slack every few hours. The updates arrive on time, but people have to read each one closely to learn whether anything is on fire.

A recurring monitor or digest in Claude Tag, which is Claude working in Slack, posts to the channel again and again, so the task should spell out the shape of each post. Three things belong in it: how long each item should be, which status legend to use, and what to leave out. Then the channel can read every post at a glance.

```text
@Claude every 6 hours, check #alerts and post one line per item: 🔴 needs a person, 🟡 watch, 🟢 fine. Skip 🟢 unless something changed.
```

Here the length is one line, the legend has three colors, and unchanged green items are dropped.